**Questions and answers: thinking blocks in multi-turn Claude API conversations**

*What does thinking add to a response?*
Two block types are tied to thinking on the Claude API. One is the thinking block and the other is the redacted thinking block. An application that uses thinking should be written with both in mind, since a response can contain either kind.

*What do I need to learn about these blocks?*
Four subjects have documented rules: summaries, signatures, streaming, and returning the blocks to the API. A developer who only displays thinking cares most about summaries and streaming. A developer who stores a conversation and continues it later also needs the rules for sending blocks back.

*If a conversation has thinking blocks from earlier turns, does Claude keep them all?*
There is no answer that covers every model. Each Claude model has its own behavior for which earlier thinking blocks it keeps, so the question has to be asked about the specific model in use.

*Does thinking take up room in the context window?*
Yes. The context window is the amount of content a model can work with at once, and thinking counts against it according to documented rules. An estimate of how long a conversation can run should include thinking.

*Is prompt caching affected?*
It can be. The prompt cache holds prompt content for reuse across requests, and certain changes invalidate it when thinking is involved. Anthropic covers cache invalidation in the same topic as block retention and context counting, under thinking context and caching.

*Can notes from one model be reused for another?*
Not for retention. A note saying which earlier blocks are kept is only meaningful when it names the model that it describes.